**`/usage` recommendations on Claude Code plans**

Running `/usage` at the Claude Code prompt on a Pro, Max, Ultra, Team, or Enterprise plan shows a usage breakdown. For any behavior behind 10% or more of your recent usage, the breakdown recommends a change. The behaviors it covers include long context, where Claude reads the full conversation on every request, and cache misses, where a request after a long break reprocesses the full context.

```text
/usage
```